**The call has ended. Can the old messages go now?**

Not for that reason alone. Consider a Claude Messages API conversation in which an async tool call began, the conversation was compacted at a token threshold while the call was unfinished, and the call later ended. The history preceding the compaction point was retained so the call could receive its results, and it stays in place past the call's end. The deciding question is whether a call was running at the `compaction` block. When none was, dropping everything before that block is normally fine.